Shipping labels for a craft marketplace are produced by an agent that calls one carrier API and installs a barcode library along the way. The developer left the network wide open, reasoning that listing every package registry by hand would be tedious.

Claude Managed Agents (beta) makes that list unnecessary. A cloud environment with `limited` networking names the hosts it needs in `allowed_hosts`, and `allow_package_managers` adds a set of public registries and code hosts that Anthropic maintains and can change. In the Python SDK:

```python
environment = client.beta.environments.create(
    name="label-printer",
    config={
        "type": "cloud",
        "networking": {
            "type": "limited",
            "allowed_hosts": ["api.example.com"],
            "allow_package_managers": True,
        },
    },
)
```

Here `api.example.com` stands for the carrier. This setup reduces the risks of `unrestricted` networking without removing all of them: a successful prompt injection in untrusted input could still copy files out through an allowed host.